# Decision guide: deleting External Storage through the Claude API

External Storage is a bucket in an organization's own cloud account, registered through the Claude API. The beta endpoint that deletes it is:

```
DELETE /v1/organizations/external_storage/{external_storage_id}
```

The result depends on the state of the storage, so work through these questions.

**Is the storage pending configuration, available, or active but never attached?** If so, it is deleted at once, with one exception covered by the next question.

**Does an Enterprise Frontier Safeguards workspace policy list it?** In that case the immediate deletion does not apply, even for storage in one of those three states.

**Is it any other storage?** The request gets a 400, and the error says what to do next.

**Did the 400 come from storage whose status is `draining`?** Here the 400 can mean that this very delete started a removal that can't be undone. Check by calling Get External Storage, which returns one External Storage in the organization:

```
GET /v1/organizations/external_storage/{external_storage_id}
```

When `status.removal_started` is true, send the delete again later to finish.

**Would activating the storage change its state?** For draining storage it would not. Activate External Storage, `POST /v1/organizations/external_storage/{external_storage_id}/activate`, verifies pending storage and makes it available, but it hands back available, active or draining storage as it was, without performing any check.